If `--chrome`, `/chrome` and the browser tools are unavailable in Claude Code, an organization admin may have switched them off. Since release 2.1.260, Claude Code respects an organization-level admin setting for this, and all three are unavailable while it is off. The setting in question is the Claude in Chrome admin setting.